After months of working with AI, a novelist named Tomas thinks his pages are fine, but he has noticed that he now opens a chat window before he has sat with a scene himself. He has no word for what changed.

The Description and Discernment lesson of Claude Academy's "AI Fluency for Creative Work" course calls this layer Performance. In the lesson, Performance means your behavior as a working creator, and it is the layer of practice most affected by AI over time. It stands beside two other layers, Product and Process. Each layer runs its own loop of Description and Discernment, so Tomas would first describe how he works as a creator and then convert that description into explicit standards to evaluate against, separately from his standards for the finished pages.